"Improving frontend design through Skills" is an article that Anthropic published on claude.com on November 12, 2025. It is filed under the product Claude apps and lists a reading time of 13 minutes. The article gives best practices for building richer, more customized frontend design with Claude and Skills, where a skill is a document of instructions and domain knowledge that Claude loads when a task needs it.